"Can we put five stars in the behind-the-scenes code so my candles look better in search?" asks Priya, whose new soy candle line has no customer reviews yet.

Under the catalog refresh rules of the seo-ai-visibility skill, which ships in Anthropic's small-business plugin, the answer is no. Product schema is the structured markup that describes an item to machines, and the skill tells Claude to mark up only what is true and visible. The list it gives is price, availability, brand, SKU, and ratings that come from real reviews on the page.

Priya's candles can have their price, availability, brand and SKU marked up, provided those values are accurate and visible. A rating does not qualify, because no real reviews appear on those product pages. It would qualify only when it comes from actual reviews shown there.